The commercial-legal cold-start interview, in Anthropic's claude-for-legal repository, asks its own questions when a team has no playbook. On limitation of liability, it covers the standard cap, accepted carveouts and what the team has walked away from, naming confidentiality, IP indemnity and gross negligence as typical carveouts to confirm. On indemnification, it asks about mutual versus one-way, IP infringement indemnity and categorical refusals. On data protection, it asks whose data processing agreement (DPA) is used, which vendors need SOC 2, and whether subprocessor rights are blocking or notification.